Dates are held per line item in the contract used for extracted requests for quotation because the parts in a single package need not share a delivery date. Quantities and certifications can also differ from one part to the next, and none of this is considered unusual. The explanation is given by customer-inquiry-intake, the skill in Claude for Manufacturing that extracts incoming RFQs.